**I want a "tokens so far" meter in my UI. The server already holds my message thread, so how do I ask it for the size?**

You can't point token counting at a thread. A token counting request that includes `thread` returns a 400 error. Message threads on the Claude API (beta header `message-threads-2026-08-12`) let your continue requests skip the history, the system prompt and the tools, but a count needs all of them. Build the counting request from your own copy: put in the full conversation, add the `system` and `tools` values that you used when you created the thread, and leave `thread` out.